**The execution loop in the Claude Agent SDK**

The execution loop that the Claude Agent SDK runs when an agent starts is the same one that powers Claude Code. It has a repeating shape. Claude evaluates the prompt, calls tools to take action, and receives the results of those calls. The cycle then repeats until the task is complete. Both the Python and TypeScript SDKs run this loop.